`client.beta.environments.archive()` and `client.beta.environments.delete()` end the persistence of an environment, the sandbox configuration in Claude Managed Agents (beta). Until one of them is used, the environment persists. An archived environment is read-only and accepts no new sessions. The Python SDK offers these calls alongside two for reading environments:

```python
environments = client.beta.environments.list()
env = client.beta.environments.retrieve(environment.id)
client.beta.environments.archive(environment.id)
client.beta.environments.delete(environment.id)
```

`retrieve`, `archive` and `delete` each take the environment's ID, while `list` is called here with no arguments.